**Shared headers in the AWS and Google Cloud Update Deployment examples**

`Content-Type`, `anthropic-version` and `anthropic-beta` are the three headers common to the Claude Platform on AWS example and the Google Cloud (Anthropic managed) example of the beta Managed Agents Update Deployment endpoint, `POST /v1/deployments/{deployment_id}`. Their values are `application/json`, `2026-10-21` and `managed-agents-2026-04-01` respectively:

```bash
-H 'Content-Type: application/json' \
-H 'anthropic-version: 2026-10-21' \
-H 'anthropic-beta: managed-agents-2026-04-01'
```

Authentication is added separately and is specific to each platform.